Step 1 of the Skill Creation Process in the plugin-dev plugin's skill-development skill is titled "Understanding the Skill with Concrete Examples". It calls for a clear understanding of how the new skill, a package that extends Claude's capabilities, will be used. The examples come directly from the user, or they are generated and then validated with user feedback. Skipping the step is acceptable only when usage patterns are already clearly understood, and it stays valuable even for an existing skill. It concludes once there is a clear sense of the functionality the skill should support.